The org-planning skill in the human-resources plugin of anthropics/knowledge-work-plugins lists the IC-to-manager ratio among its healthy org benchmarks. IC stands for individual contributor, so the ratio compares the number of individual contributors with the number of managers. The skill gives 6:1 to 10:1 as the healthy range. A ratio below 4:1 is its warning sign, which it reads as the organization being top-heavy.